**Q: Foundry client in the Anthropic PHP SDK: does it do files? Skills?**

Yes to both, provided your SDK is recent enough. Version 1.5.0 of the Anthropic PHP SDK (`anthropics/anthropic-sdk-php`), released on 2026-11-04, added files and skills to the Foundry client, the SDK's client for Foundry. The two arrived together in that release, so one upgrade covers them. If your PHP project uses the Foundry client and you can't find files or skills on it, look at the installed version first and move to 1.5.0 or later.